The custom-connector skill in Anthropic's Claude for Manufacturing plugin splits the work at the top two tiers of its access ladder between itself and people. At Tier 1, where a vendor MCP server exists, it produces a research finding, a plan-tier check, step-by-step setup instructions, a scope recommendation and a test call once connected; the customer's admin generates credentials and enables the connector. At Tier 2, a community MCP, it produces an evaluation covering currency, maintainer, requested scope and security review, plus a recommendation and setup instructions; the customer or an engineer installs it.